**`incognitoChatsEnabled`**

`incognitoChatsEnabled` lets users of Claude Desktop on third-party platforms (3P) start incognito chats when an administrator sets it to `true`. It is off by default. An incognito chat stays out of the user's history and search, and Claude doesn't use memory in it. The key needs Claude Desktop 20.10192.0 or later, and devices should be updated first because earlier versions don't recognize it. The app deletes incognito chats, and deleted ones can't be recovered, so an organization that must keep users' conversations should leave the key unset.